Kofi asked for refreshed numbers on a packaging company without attaching his spreadsheet, and he wonders which files he should expect to get back.

The `model-update` skill in Anthropic's `anthropics/financial-services` repository lists three outputs in its sixth and final step:

- An updated Excel model, if the user provides the existing model
- An estimate change summary, in markdown or Word
- An updated price target derivation, meaning the working behind the target share price

Only the first carries a condition. The skill updates a workbook that the user supplies, so Kofi needs to provide his existing Excel model if he wants a revised one returned. The estimate change summary and the price target derivation are listed without that condition.